**Three protections for workflow jobs that call Claude**

Three security protections cover every GitHub Actions job that calls Claude in the anthropics/claude-code repository. The first is a runner with an egress firewall, meaning one that filters the job's outbound traffic. The second is an allow list naming the hosts the job may reach. The third is auto permission mode, set with `--permission-mode auto`. Whenever a workflow is added or changed, these protections have to stay in place. That rule is written in the repository's `CLAUDE.md`, the guidance file for Claude Code and other coding agents that work there.